When one Anthropic TypeScript SDK client should be handed a specific OpenTelemetry tracer provider, or should run with a chosen content mode such as `"content"`, both settings go in when the client is constructed. The provider is given as `tracerProvider`. The mode sits one level deeper, as `contentMode` inside a `traces` object. These fields belong to a single constructor option named `openTelemetry`.

```typescript
import Anthropic from "@anthropic-ai/sdk";

const client = new Anthropic({
  openTelemetry: {
    tracerProvider: provider, // an OpenTelemetry tracer provider
    traces: { contentMode: "content" },
  },
});
```